With `xlsx` and `pptx` both attached to a Claude Messages API request, how does a model like `claude-opus-5-6` learn what each Agent Skill offers before opening it? Each Skill's name and description are placed in the system prompt. Full instructions stay unloaded until they are needed, and a Skill is loaded and used automatically once it proves relevant to what the user asked. The opening step, which applies to every Skill named in the `container` parameter, is called metadata discovery.